**Matching hosts and queries in an Agent Proxy hook**

A host rule on Claude Code's self-hosted Agent Proxy compares against a normalized name: lowercase letters, no dot at the end, and the `xn--` punycode form for international names. Query rules see true values, even for redacted parameters. Scheme and port are present too, because the target is absolute, as in `https://git.example.com:443/org/repo/info/refs?service=git-upload-pack`, sitting between `GET` and `HTTP/1.1`. All of this comes from the request line that the proxy gives the request hook, the executable named `request`, on standard input.